**Default workspace as the fallback for Claude Console sign-ins**

The default workspace receives requests from people who sign in to certain apps with a Claude Console account and never select a workspace. That fallback role matters to an organization with legacy zero data retention (Legacy ZDR) that wants 30-day retention somewhere so it can use Covered Models such as Claude Opus 5.6. Enabling 30-day retention in the default workspace covers those fallback requests as well. Turning it on for a different workspace avoids retaining them.